Agent replacement in the Anthropic Terraform provider has a side effect that the plan omits: all of the agent's deployments are archived, permanently. Destroying the agent does the same. Editing the deployments to use a new agent within that apply offers no protection, because Terraform's default order destroys the old agent first. Move the deployments in one apply, and remove the old agent in a later one after the first succeeds.